A customer who wants a refund can be given instructions, or the refund can be carried out for them. In the second approach, an AI agent verifies eligibility, runs the refund through the payment system, and takes every step a human agent would have taken. Ashwin Sreenivas, CTO of Decagon, used this example to explain that "our AI agents actually complete tasks for customers." Anthropic's case study on Decagon states that, with Claude, end-users get their issues resolved with no human intervention in most cases.